**On Claude Platform on AWS I passed the `estrg_` ID of our S3 storage when creating a workspace. I assumed that ID always works, but I got `invalid_storage_arn`.**

For AWS storage on Claude Platform on AWS, the `estrg_` ID is rejected. Name the storage by its bucket ARN:

```
arn:<partition>:s3:::<bucket_name>
```

Responses return this ARN as the storage's `id`.

The beta Create Workspace endpoint (`POST /v1/organizations/workspaces`) returns `invalid_storage_arn` with HTTP 400 on that platform in two situations. One is an External Storage ID that is neither a bucket ARN nor an `estrg_` ID. The other is your case, an `estrg_` ID that belongs to AWS storage. Replace it with the bucket ARN and resend the request.